**Replying now and delivering a custom tool's result later**

Waiting for a long-running custom tool before answering Claude's call is not the only option in the Claude API. An application can split its answer: a first `tool_result` block responds to the call before the tool completes, and a subsequent `tool_result` block brings the result. This pattern is known as making tool calls async, and the request and the tool loop need additional setup for it. What enables it on the result block is an optional field named `status`.